Millions of Latin American business WhatsApp numbers are held in a database belonging to the startup BrainLogic. When someone wants to find a business or service close by, Claude draws on that database to put the person in direct contact. Anthropic's customer case study lists this as local business search, one of the features of BrainLogic's AI assistant Zapia.